**Design note: who has to reach what around an MCP tunnel**

Several failures of a Claude Enterprise MCP tunnel can come down to one party being unable to reach an address. This note lists those parties so that network rules and OAuth settings can be planned together. It applies to research preview tunnels only on release 3.0.0 or later.

**Members' browsers reach the sign-in URL.** If sign-in redirects to a tunnel address that doesn't load, give browsers a URL that they can open. When Claude finds the endpoints through a Tunnel OAuth configuration, set **Authorization endpoint** to that URL.

**Claude reaches the token endpoint.** An unreachable token endpoint is the usual reason that a connector never connects after a successful browser sign-in. Send the token exchange through the tunnel by adding a route for the authorization server. Together with an Owner, put that route's tunnel hostname in the Tunnel OAuth configuration's **Token endpoint**, and in **Registration endpoint** if there is one. To test the change, watch the proxy's log during a sign-in for a token request that arrives and is answered by the authorization server. Tell members beforehand that they have to connect again.

**The machine that verifies releases reaches `tuf-repo-cdn.sigstore.dev`.** When cosign prints `tuf refresh failed`, allow that connection or verify from a different machine. Until verification passes, the chart or image must not be installed or run.

**The daily certificate renewal depends on an egress rule on Helm.** Where the setup component issues the server certificate and renewal has stopped, check the `cert-renew` rule in the egress policy and read the logs of the CronJob's failed Jobs. On Docker Compose, the item to check is the renewal schedule.